**Q: Class A on one platform, Class I on another. What does the Claude for Financial Advisors alts-brief skill do?**

A: It calls the pair unresolved. That covers names matching but for fund number (Fund V vs. Fund VI), share class (Class A vs. Class I or no class) or a legal suffix only one carries, plus positions given only as an identifier no source ties to a name.

Both rows stay and count, and "For the advisor" asks whether they are the same fund. Every affected total and flag names the pair and says what it would be if they are one fund, since silent double counting overstates the book. If their figures differ at one as-of date, it says they would then conflict, and the advisor is also asked which figure is right.